Rafael, a freelance growth consultant, has Amplitude, Mixpanel and a third dashboard open in separate tabs. He has been clicking from one to the next and asking Claude in Chrome about each in turn, and he is unsure which pages Claude can actually reach.

Claude's tab group solves both problems. It is the set of Chrome tabs that the Claude in Chrome extension can access. For metrics spread over several tools, Rafael drags the Amplitude tab, the Mixpanel tab and any other dashboards into that group. A green banner confirms that Claude can access all of them.

From then on Claude reads across every tool simultaneously, with no manual switching. Rafael, already logged into each tool in Chrome, can send one prompt that lists the metrics he needs from each dashboard.